Ravi's Claude Code plugin looks up support tickets through an MCP server. In tests, the ticket tool is missing, even though he has MCP servers configured for his own daily sessions.

Personal MCP servers don't load in a `claude plugin eval` run (Claude Code v2.1.269 or later). Runs use mocks by default, which are files that answer tool calls in place of a server. A missing plugin MCP tool therefore needs a mock file:

```text
mocks/<server>/<tool>.md
```

The file's body is the tool result and can use substitutions such as `{{input.<field>}}`. Alternatively, Ravi can grant the plugin's real servers instead of using mocks.

The machine matters too. Mocked cases fail on a machine that has a `managed-mcp.json` file, so Ravi must run a mocked suite on a machine without one.